Tome is a small software company located in North America and the subject of an Anthropic customer case study titled "Tome uncovers strategic insights for sales teams with Claude." According to that case study, Tome uses Claude through the Claude Platform to power its AI sales assistant. The assistant quickly synthesizes vast amounts of information and uncovers key strategic insights about target accounts, meaning the companies that a sales team wants to sell to.